**The previous turn's result as a crash fallback**

The result message of the turn before a crash is the first place to look when the Claude Code process dies during a Claude Agent SDK call. In streaming input mode, where one `query()` call carries multiple user turns and each turn emits a result, that earlier result holds the running total. It can't help in two cases: when no result arrived before the crash, and when the preceding turn was the `/clear` itself, because that result covers only the reset. Summing assistant message usage is the fallback for those cases.